**Same prompt works against the Claude API directly but dies through LiteLLM's `/chat/completions`. Why the difference?**

*It's always the requests where Claude thinks for a long time. Quick ones are fine either way.*

The difference is in which events reach your client. While Claude thinks, the Claude API keeps the stream open with events that have no text, such as empty `thinking_delta` events. The LiteLLM gateway's OpenAI-format routes, `/chat/completions` among them, drop those empty events. Your client then waits without them, and long thinking can outlast its timeout.

This can happen even if your app never shows thinking summaries. To avoid it, raise the client's timeout, switch to LiteLLM's `/v1/messages` route, or, on a LiteLLM proxy, set `sse_keepalive_ping_interval_seconds` to `15` under `litellm_settings` in its configuration file.